**To be safe, I sort Compliance API remote session messages by `created_at` before storing them. Now a reply occasionally lands ahead of the message it follows. Is the data wrong?**

The sort is causing it. In remote session transcripts, which the Compliance API offers to Claude Enterprise organizations, a message's `created_at` is a commit timestamp. Two consecutive messages can have an identical value, or their values can be slightly inverted, so ordering by that field can shuffle neighbors.

Keep messages in the sequence the API returns them, which is oldest first unless you pass `order=desc`. If your database doesn't retain insertion order, save your own position number with each message as you page through, and order by that.